**Does Claude Code's /goal only work in an interactive session? I run Claude Code with `-p` a lot.**

No, it is not limited to interactive use. The `/goal` command, which takes a completion condition such as all tests passing and keeps Claude looping across turns until that condition is true, is supported in three settings. You can use it in an interactive Claude Code session, you can use it with the `-p` flag, and you can use it over Remote Control. Your `-p` runs are therefore covered along with the other two.